A friend at another company shows Viktor a long list of extra variables used to connect Claude Code to that company's AI proxy. Viktor has set only an address and a token for his own employer's proxy, and he wonders whether he should copy the rest just in case.

He shouldn't. Such a proxy is an LLM gateway, run between Claude Code and the model provider, and every gateway connection needs two things: the base URL in `ANTHROPIC_BASE_URL` and a credential. Some gateways need additional Claude Code configuration, such as a custom header, a credential helper, model discovery, a provider-format base URL, or turning off traffic outside the gateway path.

Those extras should be set only if the administrator named them or the network restricts egress, meaning outbound traffic. Neither applies to Viktor, so he keeps his two variables.